**How to build a lecture slide deck with an AI assistant**

These steps follow the Creating Learning Materials exercise in Lesson 4 of Claude Academy's AI Fluency for Educators course, estimated at 50 minutes. The slide deck is one of four options, alongside a study/revision guide, an interactive in-class exercise and a knowledge check quiz. All four move through setting up the task, creating and refining, and a final check.

**Before you start.** Continue your course (re)design conversation from lesson 2, or have it output a summary and use that as input for a new conversation. You can also share the course's video transcripts with the AI.

**Set up the task.**
1. Share your course context and name the specific topic.
2. Explain your presentation style and classroom dynamics.
3. Discuss what the slides should accomplish and what you will provide verbally.
4. State any visual preferences or institutional templates.

**Create and refine.**
1. Ask for an initial slide outline.
2. Judge whether the flow is logical and the complexity appropriate.
3. For each slide, consider what you would add or modify.
4. Pick one crucial slide and develop it in detail together.
5. Give reasons with your feedback. In what the course calls the Description-Discernment loop, you explain why a suggestion does or does not suit your students instead of simply approving or discarding it.
6. Combine the results to build out the full deck.

**Run the final check.** Verify factual accuracy, note where images or citations are needed, and document how AI contributed to the deck.